**`availableModels` and the Default option in Claude Code**

`availableModels` is the Claude Code allowlist that restricts which named models users can switch to. Under the default prefix matching, where an entry also permits later releases that extend it, the list alone can leave the Default option in `/model` on the account's runtime default model. An admin who intends to restrict that default model needs a second step: either set `enforceAvailableModels` as well, or block that model with a managed setting such as `deniedModels`.